**Briefing: Claude Sonnet 4.6 and the December 8, 2026 model selector change**

On November 24, 2026, Anthropic published an entry in the claude.com changelog under the label "Deprecated" and the title "Claude Sonnet 4.6 leaves the model selector December 8." The model selector is the place where a Claude user picks which model to use.

**What was announced.** Claude Sonnet 4.6 was scheduled to leave the model selector on December 8, 2026. The removal covered chat and Claude Cowork for people on the Free, Pro, Max, and Ultra plans, and it extended to Claude Desktop and Claude Mobile.

**What was excluded.** Anthropic stated that Claude Code, Team and Enterprise plans, and the Claude API were not part of this change.

**The recommended replacement.** The entry named Claude Sonnet 5.5 as the model to move to. Its summary told users: "Switch your chats to Claude Sonnet 5.5 before then," meaning before December 8.

**What would happen to existing chats.** Anthropic's wording on this point was short: "Nothing is deleted." Beginning on December 8, 2026, a user's Sonnet 4.6 chats would start moving to another model as the user continued them. The destination would be either Claude Sonnet 5.5 or the user's default model. This automatic move was not described as universal, because the entry also said that some chats would not switch on their own.